An aquarium's web developer must tell her manager, in a single chat message, how big tonight's test of the Claude-powered visitor Q&A bot is and how long it will take. Her instinct says a quarter of an hour.

The Claude API skill's eval-building workflow has a one-line form for this, and the run proceeds on a yes:

```
N cases × R reps on <model>, ~Z minutes
```

N counts test cases and R counts repetitions. Z is never a guess. She times a pilot, a trial of M cases, from start to finish and scales it:

```
(pilot wall-clock) × (N cases / M pilot cases)
```

A 10-case pilot lasting 4 minutes, scaled to 120 cases, gives 48 minutes. If the manager asks about cost or sets a budget, a full estimate from the pilot's `usage` replaces the one-liner.